Deals get priced on forward earnings, according to the IB/M&A reference in S&P Global's tear-sheet skill (GitHub repository anthropics/financial-services). A comparables table limited to backward-looking, trailing multiples therefore falls short if forward figures could have been shown. The skill turns this into a conditional requirement: when the tools supply forward multiples, labeled NTM for next twelve months, the Trading Comps table must include them. The bolded instruction reads "Forward multiples are mandatory when available."